`sessionUsersQOSSummary` is the Zoom QSS API operation that lists the QoS Summary for the users of a session. In the QSS reference of the partner-built Zoom plugin for Claude, it is the only operation under the Video SDK Sessions tag; the other two QSS operations are tagged Dashboards. Its method and path are:

```
GET /videosdk/sessions/{sessionId}/users/qos_summary
```